**`CLAUDE_CODE_ENHANCED_TELEMETRY_BETA` and OTLP export**

`CLAUDE_CODE_ENHANCED_TELEMETRY_BETA=1` is the beta setting that the Claude Agent SDK needs in order to export traces. It is required only for that signal and can be omitted by a deployment exporting metrics and logs alone. Together with the variables below, it enables OTLP (OpenTelemetry Protocol) export of all three signals. Replace the example endpoint with the address of your own collector.

```bash
CLAUDE_CODE_ENABLE_TELEMETRY=1
CLAUDE_CODE_ENHANCED_TELEMETRY_BETA=1
OTEL_TRACES_EXPORTER=otlp
OTEL_METRICS_EXPORTER=otlp
OTEL_LOGS_EXPORTER=otlp
OTEL_EXPORTER_OTLP_PROTOCOL=http/protobuf
OTEL_EXPORTER_OTLP_ENDPOINT=http://collector.example.com:4318
```